**Q: I read that MVB Bank got a loan operations task down to half an hour with Claude. Does that time still include a person checking the result?**

Yes, it does. Anthropic's case study on MVB Bank reports that a loan operations workflow which used to take 6 hours takes 30 minutes with Claude, and the 30 minutes includes human review. A person is still looking at the result before the task counts as done. The case study also gives a 99% accuracy rate for that workflow. The work is done by what MVB calls a "digital worker," one of the reusable automations the bank built in-house to handle routine manual tasks.